# The four PostgreSQL connection strings of a self-hosted Claude Managed Agents server

A self-hosted Claude Managed Agents server keeps its data in one of two stores, chosen by `store.backend`. The default, `memory`, loses its contents on restart. The alternative is `postgres`, and every setting described below applies only under that backend.

One connection string is mandatory. `store.database_url` (`CMA_STORE__DATABASE_URL`) has no default, so a `postgres` deployment must provide it. Three more strings serve narrower jobs, and each takes the value of `store.database_url` when left unset:

| Setting | Used for |
| --- | --- |
| `store.control_database_url` | The server's own upkeep connections, such as its heartbeat |
| `store.listen_database_url` | The single connection that listens for notifications |
| `store.migrate_database_url` | The server's `migrate` command |

Their variables are `CMA_STORE__CONTROL_DATABASE_URL`, `CMA_STORE__LISTEN_DATABASE_URL`, and `CMA_STORE__MIGRATE_DATABASE_URL`.

The fallback matters when a connection pooler is involved. A pooler in transaction mode can carry neither the listening connection nor the migration connection. If `store.database_url` points at such a pooler, those two settings inherit it, so they need strings of their own that avoid it.

Migration can also run under a separate database role. In that arrangement, `store.migrate_grant_to` (`CMA_STORE__MIGRATE_GRANT_TO`), which is unset by default, names the role that the servers use. Every migration then grants that role the privileges it needs. Kubernetes deployments set `migrate.grantTo` in the Helm chart instead.

Pool size is a separate setting. `store.pool_max_conns` (`CMA_STORE__POOL_MAX_CONNS`) limits how many database connections the pool of one server opens. It defaults to `24` and can go no lower than `4`.